**Combining Claude Code's customization features**

CLAUDE.md, skills, hooks, subagents, and MCP servers can all be used at the same time in Claude Code, and they are meant to be combined. A typical setup might include CLAUDE.md for always-on project standards, skills for task expertise that loads on demand, hooks for automation triggered by events, subagents for isolated delegated work, and MCP servers for external tools and integrations. Forcing everything into skills is a mistake when another option fits better.